Halfway through a long run, a graduate student in combinatorics opens the run folder and wonders which files actually shape the next set of questions. In the siege skill of the math-proof plugin, the judge is the sub-agent that plans each round, and its plan brief lists its inputs inside the run directory DIR, where r is the round number:

- `problem.md`: the problem.
- `notes.md`: the judge's running notes.
- `summary.md`: the previous round's running summary, absent in round 1.
- `ledger.md`: the claims ledger, absent or empty until something is recorded.
- `index.md`: the status of each query.
- `round{r-1}_q*.answer.md`: the previous round's results whose index status is "answered"; there are none in round 1.
- `extra_q*.answer.md`: answers to extra queries, if any exist.

So a missing `summary.md` or an empty ledger during round 1 is expected, not a fault.